`?limit=` and `?page=` control pagination on `GET /v1/organizations/external_storage`, the Admin API endpoint that lists an organization's customer-owned Amazon S3 buckets in Enterprise Frontier Safeguards (beta). Results arrive newest first, 20 to a page by default. Passing `?limit=` raises the page size to as many as 1,000. To fetch the following page, take `next_page` from the response and send it as `?page=`.